**Can I read tool calls and the stop reason from a Claude reply in OpenAI format?**

*I'm new to this. A coworker said that testing Claude with the OpenAI SDK only gives you plain text back, so my tool-handling code would be useless. True?*

Your coworker is mistaken. In the Claude API's OpenAI SDK compatibility layer, which lets an official OpenAI SDK talk to Claude models, `choices[].message.tool_calls` is fully supported, so the tool calls are where your code expects them. Four other per-choice fields have full support too: `choices[].finish_reason`, `choices[].index`, `choices[].message.role` and `choices[].message.content`. That covers the text of the reply, its role, its position in the array and the reason generation finished.